**Q: `mcp_server_url` looks truncated. Where did the path go?**

Nothing was cut off by accident. On the `mcp_server_managed_auth_updated` activity in Anthropic's Compliance API, which records changes to an MCP server's enterprise managed authorization (auto-connect) settings, `mcp_server_url` holds only the server's origin at the time of the change. The origin is the scheme, host and port, with the default port omitted. The path is never included.

The field is null in two cases: when the origin is not available, and on activities recorded before the field was limited to the origin. Older records therefore give you no URL here. To match an activity to a server, use `mcp_server_id`.